**How should I set up the federation rule for a job that pulls Safety Case messages?** I figured I'd match all our backend identities and use a low-privilege service account.

Change both parts of that plan. On Claude Platform, a workload gets its token for reading flagged messages through Workload Identity Federation, set up this way:

1. In the Claude Console, create a federation rule with the `flagged_messages:read` scope.
2. Match the rule to one exact workload identity, the job that does the reading.
3. Make sure the rule's service account has the admin role, which it needs.

The resulting token covers every workspace in its organization. The SDK picks it up from your federation settings, provided variables such as `ANTHROPIC_API_KEY` are unset. The Safety Cases API is a beta part of the Compliance API.